A game studio generates character dialogue with several Claude models. Its analyst fetches one report per model and stitches them together to chart daily consumption. One grouped request replaces that loop. On the usage endpoint of the legacy Usage and Cost API, available to Claude Console organizations, the `group_by[]` query parameter splits results by a dimension:

```bash
curl "https://api.anthropic.com/v1/organizations/usage_report/messages?\
starting_at=2025-01-01T00:00:00Z&\
ending_at=2025-01-08T00:00:00Z&\
group_by[]=model&\
bucket_width=1d" \
  -H "anthropic-version: 2026-10-21" \
  -H "x-api-key: $ANTHROPIC_ADMIN_KEY"
```

The pair `group_by[]=model` and `bucket_width=1d` yields daily usage by model. To split along two dimensions at once, the analyst repeats the parameter: `group_by[]=inference_geo&group_by[]=model` groups by both data residency geo and model. The key in the header is an Admin API key.